**The modelPicker setting in Claude Code**

`modelPicker` is a Claude Code setting that lets an organization decide which models its developers see when they run the `/model` command. It curates that list with a set of models that is both ordered and labeled. Anthropic's changelog entry for the feature illustrates it with Claude Code managed settings code that adds a labeled `modelPicker` list of Amazon Bedrock models. The command whose list it shapes is:

```
/model
```